A team whose application rewrites conversation history needs to know what lost reasoning costs and whether its fixes worked. On Claude models with preserved thinking, such as Claude Fable 5.1, history edits invalidate later `thinking` blocks. If an eval already exists, the team freezes one input set and compares three conditions on it: today's request-building harness, that same harness dropping invalid blocks through `drop_block`, and the repaired harness with `drop_block` again. This A/B/C design for Claude API migrations is called the three-arm protocol.